### The 30-day limit on cloud session VMs

Thirty days from creation is the longest a single VM lasts for a Claude Code cloud session hosted by Anthropic. The limit holds even if the session has been active, so activity alone won't prevent reclamation. Files that exist only on that VM are lost when it goes away. This upper bound of 30 days is one of two routes to an expired environment in Anthropic-hosted cloud sessions, the other being reclamation after inactivity.